**New to plugins here. How do I get going with Claude for Manufacturing, and which plan do I need?**

Anthropic's setup instructions are for Team or Enterprise plans. On one of those plans, install the Claude for Manufacturing plugin and tell Claude, "Set us up." Claude then does three things. It asks which systems your team uses, it tests the connectors, and it reports which skills can't fully run yet. The plugin's connectors link to Autodesk Fusion, Infor, Microsoft 365 and Oracle NetSuite, and the report at the end tells you which of the 17 skills aren't fully ready.